**Comparing the Two Skills in the Qodo Standards Plugin**

The Qodo Standards plugin in the Claude marketplace bundles exactly two skills, and they divide its stated purpose between them. The listing, found in the Engineering and Code categories, summarizes that purpose as optional workflows for Qodo rules discovery and for standards administration. The table sets the skills side by side, following their descriptions on the listing.

| | `qodo-get-rules` | `qodo-manage-standards` |
|---|---|---|
| Actions | Retrieve and apply | Discover, configure and manage |
| Object | Qodo coding rules | Qodo Review Standards |
| Context named | Implementation, planning, refactoring or code review | Managed tools through MCP or the CLI |
| Use cues | The phrases "get rules", "load qodo rules" or "relevant standards" | Tasks such as setting up a skills/plugin repository for reviews and mapping review skills to target repositories |

The clearest difference lies in what each skill acts upon. With `qodo-get-rules`, the coding rules are brought into a piece of engineering work and applied there. With `qodo-manage-standards`, the Qodo Review Standards themselves are the thing being found, configured and managed.

Their descriptions also signal use in different ways. The description of `qodo-get-rules` quotes short phrases, while the description of `qodo-manage-standards` names setup tasks and states that its managed tools are reached by either of two routes, MCP (Model Context Protocol) or the CLI (command-line interface).

Review appears in both. Code review is one of the four activities for which `qodo-get-rules` retrieves relevant rules, and review is the subject of the standards and skill mappings that `qodo-manage-standards` handles.